**Q: What can I actually see with OpenTelemetry on Claude Platform? Only Messages API calls, or agent activity too?**

Agent activity is included. OpenTelemetry support traces Messages API requests, tool uses and Managed Agents sessions. The spans come from two places:

- **SDK tracing:** the Anthropic SDK emits spans in your application, covering each request it sends and each tool that its tool runner runs.
- **API tracing:** the Claude API sends spans to your observability platform, covering each model request and tool use that the API runs.

To know where a span will originate, ask who performed the work. A tool run by the SDK's tool runner shows up through SDK tracing, and a tool use run by the Claude API shows up through API tracing.